An app developer keeps emailing a sandbox server's administrator to ask where users sign in and where tokens are obtained. The administrator would like the server to publish both addresses itself.

The sample FHIR CapabilityStatement, the resource returned by `/metadata`, shows where they go. It is in the `fhir-developer` skill of Anthropic's experimental Claude for Healthcare plugin. SMART on FHIR security is declared in `rest.security`, with service code `SMART-on-FHIR` from the `restful-security-service` code system. Beside it sits the `oauth-uris` extension, which contains two nested extensions named `authorize` and `token`. Each gives its endpoint as a `valueUri`.

```json
"security": {
  "service": [{"coding": [{"system": "http://terminology.hl7.org/CodeSystem/restful-security-service", "code": "SMART-on-FHIR"}]}],
  "extension": [{
    "url": "http://fhir-registry.smarthealthit.org/StructureDefinition/oauth-uris",
    "extension": [
      {"url": "authorize", "valueUri": "https://auth.example.org/authorize"},
      {"url": "token", "valueUri": "https://auth.example.org/token"}
    ]
  }]
}
```